`servers/documents/src/index.mjs` is the MCP server that serves as the contracts engine of the healthcare plugin in anthropics/healthcare. It is plain runnable `.mjs` with no build step and no bundle, so the code in `src` is the shipped artifact and edits take effect immediately. Typechecking runs tsc over the `.mjs` files via checkJs. From the `skills/contracts` directory, the command is:

```
cd ../../servers/documents && bun run check
```

Most changes can be driven by speaking JSON-RPC to the server over stdio, without starting a full /contracts session.